Inside `*anthropic.Error`, the Anthropic Go SDK keeps four pieces of a failed exchange with the Claude API: the `StatusCode`, the `*http.Request`, the `*http.Response`, and the JSON of the error body. The body JSON is exposed much like other response objects in the SDK. This type appears only when the API returns a non-success status code, and code extracts it from `err` with `errors.As`.

```go
var apierr *anthropic.Error
if errors.As(err, &apierr) {
	fmt.Println("HTTP status:", apierr.StatusCode)
}
```